Credentials that use Claude's own identity in Claude Tag are mutual TLS, AWS or GCP service identity, and IAP. A channel manager (an Enterprise plan member who sets up assigned Slack channels without the Owner role) can't add, change or rotate these. The manager can, however, delete one from the channel's bundle, even one that an Owner added. After such a deletion, Claude has no access to that service until an Owner or a Claude Tag admin adds the credential back.